A quality engineer is writing up a cracked bracket and has to answer whether the defect has happened before. The bracket is a new part, and there are no old records to search. Anthropic's Claude for Manufacturing plugin covers both points in its shared file, "Absent is not zero, and stale is not current." When there are no prior records to check, skills are told to report "no searchable history available." Saying nothing would read as "no recurrence," a much stronger claim than the evidence supports. The guidance also says that having no prior history is not evidence of a one-off, since a new part or a new process has nothing to recur against. The skill states that fact, and it does not describe the bracket's first crack as an isolated occurrence.